**Passing safe commands fast and deferring to a scanner**

Letting `ls`, `pwd` and `echo` through quickly takes only a regex, `^(ls|pwd|echo)$`, followed by `exit 0` when the Bash command matches. Deferring to an outside tool is just as direct: the script runs `scan_result=$(security-scanner "$file_path")`, and if the exit status isn't zero it does this:

```bash
echo "Security scan failed: $scan_result" >&2
exit 2
```

Both snippets come from the plugin-dev hook migration guide for Claude Code plugins, where they illustrate very fast checks and external tool integration as jobs for script-running command hooks.